**Building an array from the `ant` command line**

To give a new agent (a Claude API resource in beta) more than one tool through flags, write the same flag once per element. The `ant` CLI collects the values into an array.

```bash
ant beta:agents create \
  --name "Research Agent" \
  --model '{id: claude-opus-5-6}' \
  --tool '{type: agent_toolset_20260401}' \
  --tool '{type: custom, name: search_docs, description: Search the documentation, input_schema: {type: object, properties: {query: {type: string}}}}'
```

Flags that accumulate like this are called repeatable flags. `--tool` is one, and `--event` behaves the same way, adding a single item per use.